A real-estate listings company runs several Claude features: a buyer chat on the Claude API, a description writer on Claude Models on Google Cloud (Anthropic managed), and a background worker built on Managed Agents. Its lead developer wants one way to learn which part of a prompt changed when caching stops working.

Cache diagnostics covers two of the three. It is available on every model through the Messages API, meaning `/v1/messages` with the `diagnostics` object, and its status is stable on both the Claude API and Claude Models on Google Cloud (Anthropic managed). The chat and the description writer can each pass the prior response's `id` as `diagnostics.previous_message_id` and read `cache_miss_reason`, whether they use `claude-opus-5-6` or `claude-haiku-5-5`. Managed Agents does not offer cache diagnostics, so the background worker cannot use it.